**Adding a 201st plugin to a Claude Tag Bundle request**

A `plugin_ids` list with 201 distinct IDs is too long for any request that adds a plugin to a Bundle. The Claude Tag API, a beta for Claude Enterprise organizations only, counts distinct entries and accepts up to 200 in such a request. Going over produces HTTP `400`, and the way out is a shorter list. In `error.details.error_code`, this failure shows up as `plugin_limit_exceeded`.